**Our team is writing up conventions for a new Zoom integration, and I'd like a short checklist for handling permissions. What does the Zoom plugin for Claude recommend?**

Three practices appear in the plugin's OAuth scopes-architecture guide, which is partner-built and lives in Anthropic's knowledge-work-plugins repository. Zoom calls these permissions scopes.

1. **Request the minimum scopes needed.** Prefer something like `meeting:read user:read` to broad admin access that the app does not need.
2. **Use granular scopes for specific operations.** Granular scopes are Zoom's newer, narrower format. `meeting:write:meeting:admin` only creates and updates meetings, whereas the classic `meeting:write:admin` also includes delete, settings and more.
3. **Document required scopes in code.** Note in a function's comment which scope it needs.